**Exit code `0` and a final `pass` line from the secret store check**

A last line that says `pass`, together with exit code `0`, means that a self-hosted Claude Managed Agents server's secret manager setup passed its check. Launch the check in the place where the server itself runs, using the server's environment. For Kubernetes that means a Job under the service account of the server, and for a host install it means the shell on that host. In both cases the command is `./cma-server validate-store -config /etc/cma-server/config.yaml`.